**Two fields that are sufficient for one block type**

Sending just `type` and `advisor` is a complete way to change an advisor's model for some Claude Managed Agents (beta) agents, and everything else in the block stays as configured. (An advisor is a second model consulted by the agent.) For agents with a `coordinator` block, the same short payload resets the omitted settings to defaults. Inspect the retrieved agent's `multiagent` block before writing the request: the two-field form is safe when the block's type is `multiagent_20261001`.